source-movable-talent is the skill in the Lusha Talent Sourcing plugin for Claude that sources talent for an open position. Its description in the Claude marketplace says to use it when the user describes a position they are hiring for, pastes a job description, or asks who is out there or available for a role. It is one of the plugin's three skills, alongside keep-a-list-live and leadership-change-sourcing.